**A smoke test for a new build machine**

After moving jobs to a fresh server, a concert-venue seating company wants one command showing that the machine can still fetch proof for a logged Access Transparency event. They know an event sits at position 41.

The transparency log is in beta and is read through the Compliance API, with the same key and scope used for the Activity Feed. This curl command requests the inclusion proof, the evidence that the event is in the log:

```bash
curl --fail-with-body -sS -G \
  "https://api.anthropic.com/v1/compliance/transparency_log/inclusion" \
  --data-urlencode "leaf_index=41" \
  -H "x-api-key: $ANTHROPIC_COMPLIANCE_ACCESS_KEY" \
  -H "anthropic-version: 2026-10-21"
```

The Compliance API key goes in the `x-api-key` header, taken here from the environment variable `ANTHROPIC_COMPLIANCE_ACCESS_KEY`. The version header is `anthropic-version: 2026-10-21`. For a different event, replace `41` with the `transparency_log_leaf_index` that the Activity Feed served on it.